**`server_no_result` on a `no_verdict` line**

`server_no_result` is a `no_verdict` reason in the Claude Desktop diagnostic report. It means that no result came back from the model provider's Auto mode review: part of the review was dropped on the way, or the provider returned none. Compare what your LLM gateway sent upstream and returned to the client with the pass-through requirements, namely the `dangerous-tool-use` beta value, the `safeguards` and `safeguard_results` fields, and the `tool_use` IDs. If everything was passed through, treat it like `server_unsupported`, whose fix is a provider and model that run the review.